Partway through an analysis with Claude Science, Claude's research plugins, Claude may request approval before running code. The right response is to look over the code and then approve it. A user who would like fewer of these requests can get that from the permission setting in the message box, by switching it to **Auto** from **Manual**. With that change Claude asks less often.